# Walkthrough: four turns of a Claude API agent with mixed history

An order-tracking agent streams Messages API responses using adaptive thinking and `display: "updates"`. The four turns below show how it handles the thinking blocks in its history.

**Turn 1: imported history.** The conversation began under a setting that didn't think, so its assistant messages have no thinking blocks. The agent sends them as they are. With adaptive thinking such messages are valid, whether a non-thinking setting or a non-thinking model produced them.

**Turn 2: two blocks in a row.** The reply's `content` starts with two thinking blocks and then a `tool_use` block. Thinking blocks come ahead of `text` and `tool_use`, and a response may hold none, one or several. Each contains reasoning or one progress update. Under `"updates"`, the `thinking_delta` events carry text for the progress update block and an empty string for the reasoning block. Other values would differ: `"summarized"` streams summary text (after the reasoning ends, on some models), `"titles"` puts one thinking title in every event that has text, and `"omitted"` sends at least one event with an empty string.

The agent displays the update, and it builds the stored message with its SDK's final-message helper so that both signatures are kept.

**Turn 3: a server tool.** More thinking blocks appear partway through `content`, after the tool result. That can happen within one response when server tools are used.

**Turn 4: another model answers.** The agent sends the earlier model's blocks along. The API discards whichever ones the new model can't read and doesn't charge for them. Stripping them in the agent would also have cost a fallback credit.